**Which MCP notifications must carry parameters**

Code that validates Model Context Protocol (MCP) 2026-07-28 messages against the schema needs to know where parameters are mandatory. A resource update always has them, as `ResourceUpdatedNotificationParams` on `notifications/resources/updated`, and so does a subscription acknowledgment, as `SubscriptionsAcknowledgedNotificationParams` on `notifications/subscriptions/acknowledged`. The prompt-list and resource-list change messages are looser: for `notifications/prompts/list_changed` and `notifications/resources/list_changed`, the schema marks the field optional and uses the general `NotificationParams` type. The field in every case is `params`.

```typescript
interface SubscriptionsAcknowledgedNotification {
  jsonrpc: "2.0";
  method: "notifications/subscriptions/acknowledged";
  params: SubscriptionsAcknowledgedNotificationParams;
}

interface ResourceListChangedNotification {
  jsonrpc: "2.0";
  method: "notifications/resources/list_changed";
  params?: NotificationParams;
}
```